**Q: To save storage, can I dedupe by dropping the `cowork_remote` session whenever I've already exported the matching chat?**

Keep both records. For a chat in the unified Claude experience, the Claude Compliance API chat endpoints (Get chat messages) are the right way to retrieve it, since they include the part that ran in the cloud. The remote session list also returns the sessions that such a chat continues in, marked `cowork_remote`, so exporting both captures most of that work twice.

The overlap isn't complete, though. Each record can hold content that the other doesn't, so discarding either one can lose data. The remote session endpoints are limited to Claude Enterprise organizations and use the same Compliance Access Key and `read:compliance_user_data` scope as the chat endpoints.